`slack_workspace_id` is the target field that names a Slack workspace when attaching a Claude Tag Bundle, a named set of access for Claude. Its value is the workspace's `slws_` ID from List Slack Workspaces, and it pairs with the type `slack_workspace`. In the Python SDK:

```python
client = anthropic.Anthropic()

target = client.beta.organization.claude_tag.bundles.targets.create(
    "capp_011CZkZjLP1cWxj5EtMmdgbq",
    target={
        "type": "slack_workspace",
        "slack_workspace_id": "slws_011CZkZnWa7xPc3uJfZe5LgT",
    },
)
```

A Bundle attached this way also reaches the workspace's channels, public ones among them. The Claude Tag API is in beta and serves Claude Enterprise organizations only.